**Is `doctor` always step one for a disconnected tunnel client?**

*I was told to run `doctor` whenever our Claude Enterprise MCP tunnel client won't connect. Does that hold when the thing is crashing or stopped?*

It holds only while the tunnel client is running. Otherwise the step depends on your install.

On Helm, check the status of the pod that isn't Ready. Anything other than `Running` is handled as a rollout that doesn't finish: match the status, such as `Pending` or `CrashLoopBackOff`, to its fix. A stalled rollout needs prompt attention, since the old pods serve only until they restart.

On Docker Compose, when the container isn't running, read its log from the deployment directory and look the error up among the tunnel client errors:

```bash
docker compose logs tunnel-client
```